**Our team just changed how a feature works, and now a bunch of our Mintlify docs are wrong. We're also outgrowing our old layout. Am I right that the Claude connector for Mintlify is meant for this kind of cleanup?**

Yes, both jobs match what the Mintlify connector's Claude marketplace listing names. It describes the connector as suited to three kinds of work: fixing outdated pages after a product change, reorganizing sections as your product grows, and drafting new content alongside the code it documents. Your stale feature pages fall under the first use, and your layout problem under the second. The third would apply when you write documentation for new code as you build it.